**Five mistaken beliefs about the Continue with Claude dialog box**

Sign-up from a connector, part of the Signing in with Claude beta, shows people who add a listed connector a dialog box with **Continue with Claude** and **Use a different login**. These beliefs send developers after the wrong cause.

**"It's on, so it should show immediately."** If Anthropic turned it on less than 2 hours ago, wait and retry before investigating anything else.

**"It appears wherever Claude runs."** Claude for iOS and Claude for Android don't display it. Adding a plugin (a bundle of connectors and tools) that holds your connector among others doesn't display it either, although it can turn up later during the plugin's setup.

**"Every connection attempt triggers it."** No dialog box appears when the button reads **Reconnect** or **Re-authorize**, as it can after a failed connection, or when your server was added as a custom connector. Someone who has the connector and has completed sign-in to your product sees it again only after removing and re-adding the connector.

**"If both options act alike, my code is broken."** The code is the last suspect. A browser logged in to your product is the first, because your server might go straight to your permission screen for either choice. Log out and retry.

**"Claude always adds `idp_hint=claude`."** It skips the parameter when your authorization URL already contains an `idp_hint` value. Report that value to Anthropic support. If neither this nor a logged-in browser explains the symptom, inspect how your server handles `idp_hint`, since it may not read the parameter.